**Q: Experienced with evals, new to the claude-api skill's full viewer. Which numbers on screen should make me suspect the setup rather than the model?**

Two patterns mean something is missing.

On the Summary chart, y-axis ticks should be short, readable numbers. A tick such as `6.838607594936709` tells you that a formatter is missing.

In the Eval table, every perf column should carry a non-trivial value. A column filled with `$0.000` or `0` means the runner didn't emit that field, so don't read it as a measured zero.

Neither pattern says anything about how your Claude app performed. Add the formatter or make the runner emit the field, then rebuild `report.html` and look again.